# Troubleshooting a Feedback Synthesis Task in Claude Cowork

This entry covers problems that come up when Claude Cowork clusters customer feedback into a one-page Voice of Customer brief.

**The Product Management plugin isn't available.** Your admin may manage plugins and may not have made it available yet. Skip the plugin step, because the synthesis prompt works without it.

**Support tickets aren't connected.** Each tool that Claude should use needs its own connector, and you control its permissions and access. Add Zendesk as a custom connector so Claude can read support tickets and their tags word for word. Google Drive can also be connected, but it is optional for this workflow.

**The output is a long list of tags.** Check whether the prompt sets a range. Asking for "5 to 7 themes" forces real clustering, which holds the brief to a single page and the discussion to the strongest signals.

**Themes are sorted only by mention count.** Ask Claude to count both how often each theme shows up and how severe it is. With both criteria named, the order reflects what matters to planning instead of volume alone.

**The brief doesn't look or sound like yours.** Drop an example you like into the working folder, the folder on your machine that Claude reads from. Claude matches the example's structure and voice.

**You don't know what to check first.** Add this line to the prompt, and start your review with the items that Claude flags:

```
flag anything you're not confident about
```